**Roadmaps and sprint planning with Claude and Craft.io: supported?**

Both are, under the capability that Craft.io's Claude marketplace listing calls execution planning. It has three parts. Claude builds data-driven roadmaps, plans sprints against team capacity, and maps dependencies between items. The sprint planning therefore takes account of how much capacity the team has, and the dependency mapping captures which items rely on others. Claude does this work while connected directly to your data in Craft.io, the product management platform, through the Craft.io MCP server.